A new hire signs in to Claude Code with her work Claude account and is turned away. She spends an hour hunting for a config option or a launch flag that might let her through. The message reads:

```text
Your organization has disabled Claude subscription access for Claude Code · Use an Anthropic API key instead, or ask your admin to enable access
```

It means the API isn't accepting subscription logins for her Claude organization. Nothing on her laptop controls that: subscription access can't be turned back on with local settings, environment variables, or CLI flags.

The hint after the `·` lists her real options. She can ask her admin to enable Claude Code access for the organization, or she can authenticate with a Console API key instead of her subscription.